Each month Helen, who chairs the architecture board at a university, reports on how the institution's digital services are being overseen. A colleague suggests the MuleSoft plugin for Claude, and she asks which of its tools relate to that oversight.

Three tools in the MuleSoft listing in the Claude marketplace carry "governance" in their names. They belong to the MuleSoft MCP (Model Context Protocol) server:

```
fetch_governance_services
fetch_governance_service_report
delete_governance_strategy
```

Two begin with `fetch`, and of those `fetch_governance_service_report` is the one whose name mentions a report. The third, `delete_governance_strategy`, begins with `delete`. The listing shows the tool names without descriptions or parameters. It describes the server overall as providing governed access to APIs, agents, MCPs and LLMs, and it offers an "Add to Claude" button.